Every Friday, Priya opens her support agent's memory store, skims transcripts from the week's sessions, and tidies the stored notes by hand. The chore takes most of her afternoon.

The Claude API has an endpoint for this job. `POST /v1/dreams` (Create a Dream) starts an asynchronous job, called a dream, that reads a memory store and the transcripts of past sessions and produces a reorganized version of that store. The call returns a dream object that Priya polls for the result. The endpoint is in beta, and the Dreams API is in research preview. The IDs and model below are placeholders.

```bash
curl https://api.anthropic.com/v1/dreams \
    -H 'Content-Type: application/json' \
    -H 'anthropic-version: 2026-10-21' \
    -H 'anthropic-beta: dreaming-2026-04-21' \
    -H "Authorization: Bearer $ANTHROPIC_API_KEY" \
    -d '{
          "inputs": [
            {"type": "memory_store", "memory_store_id": "memstore_..."},
            {"type": "sessions", "session_ids": ["sesn_..."]}
          ],
          "model": "<model-id>"
        }'
```